**Worked example: a cloud environment with limited networking (Claude Managed Agents, Java)**

The goal is a Managed Agents cloud environment named `my-dev-env` that uses limited networking while permitting package managers and MCP servers. The example uses the Anthropic Java SDK, where environments are reached through the beta namespace at `client.beta().environments()`, next to `client.beta().agents()` and `client.beta().sessions()`.

```java
import com.anthropic.client.okhttp.AnthropicOkHttpClient;
import com.anthropic.models.beta.environments.BetaCloudConfigParams;
import com.anthropic.models.beta.environments.BetaLimitedNetworkParams;
import com.anthropic.models.beta.environments.EnvironmentCreateParams;

var client = AnthropicOkHttpClient.fromEnv();

var environment = client.beta().environments().create(EnvironmentCreateParams.builder()
    .name("my-dev-env")
    .config(BetaCloudConfigParams.builder()
        .networking(BetaLimitedNetworkParams.builder()
            .allowPackageManagers(true)
            .allowMcpServers(true)
            .build())
        .build())
    .build());
System.out.println("Environment ID: " + environment.id()); // env_...
```

The first statement builds the default client with `fromEnv()`. The request that follows nests three builders, and it is easiest to read from the inside out:

1. `BetaLimitedNetworkParams` describes limited networking. Its boolean options `.allowPackageManagers(true)` and `.allowMcpServers(true)` are both switched on here.
2. `BetaCloudConfigParams` is the cloud configuration. It receives the network settings through `.networking(...)`.
3. `EnvironmentCreateParams` is the request itself. It takes the name through `.name(...)` and the cloud configuration through `.config(...)`.

Each builder is closed with its own `.build()`, which accounts for the three calls at the end. All three classes are imported from one package, `com.anthropic.models.beta.environments`.

The call returns the created environment. Its identifier is read with `environment.id()` and begins with the prefix `env_`.